**Q: My Agent Skill needs docker and internet access. Where do I say so, and should every skill I write declare its environment?**

Use the optional `compatibility` field in the `SKILL.md` frontmatter. It indicates environment requirements such as the intended product, required system packages or network access, and it must be 1-500 characters if provided. Three sample values, one per skill:

```yaml
compatibility: Requires git, docker, jq, and access to the internet
```

```yaml
compatibility: Designed for Claude Code (or similar products)
```

```yaml
compatibility: Requires Python 3.14+ and uv
```

Don't add it everywhere, though. The field should be included only when a skill has specific environment requirements, and most Agent Skills do not need it. Your docker-dependent skill is a case where it belongs.